"It describes a lovely seating plan, but no file ever shows up," says a developer building a wedding-planning app. She had trimmed the agent's tools down to reading, since it mostly studies guest lists.

That trimming is the cause. In Claude Managed Agents (beta), files placed in `/mnt/session/outputs/` are captured by the Files API so that the host application can download them, but the agent needs a way to create them. Either the `write` tool or the `bash` tool must be enabled. With both switched off, the agent cannot produce output files in that directory, and there is nothing for the app to collect.

One of the two is enough. She enables `write` in the agent's toolset and asks for the plan at `/mnt/session/outputs/seating.csv`. This applies to cloud environments, because a self-hosted sandbox has no such directory.